`openapi-generator-cli` is the tool that the OpenAPI reference of the Zoom plugin for Claude (anthropics/knowledge-work-plugins) uses to build a client from Zoom's deprecated v2 spec, for those who still need the spec, for example for custom tooling. The spec is first saved with curl as `zoom-api-v2.json`. The generator `typescript-fetch` produces a TypeScript client, and `python` produces a Python client.

```bash
curl -o zoom-api-v2.json \
  https://raw.githubusercontent.com/zoom/api/442998230a148f403c3d1de1fe7aa54937354fa9/openapi.v2.json

npm install @openapitools/openapi-generator-cli -g

openapi-generator-cli generate \
  -i zoom-api-v2.json \
  -g typescript-fetch \
  -o ./zoom-client

openapi-generator-cli generate \
  -i zoom-api-v2.json \
  -g python \
  -o ./zoom-client-python
```